**Specific descriptions and explicit feature requests**

Two related prompt edits apply when moving from earlier Claude generations to current models, including Claude 4.6 and later models and Claude Haiku 4.5. Being specific means describing exactly what you want to see in the output. Requesting features explicitly means naming extras such as animations and interactive elements whenever you want them included. A prompt for a product page, for instance, would state the layout it expects and say outright that the image gallery should be interactive.